Three checks cover the requests that the Claude Messages API newly rejects. Does the body include any of `temperature`, `top_p`, and `top_k`? Does any `assistant` message directly hold a `document` block? Does any `user` message have a `text` block with entries in its `citations` array, either at the top level of the message or nested within a `search_result` block? A yes to any one of them means a 400 error. These rejections were introduced with API version `2026-10-21`, the dated value of the `anthropic-version` header.